To find out which tools a Zoom MCP server offers right now, and with what schemas, a developer should ask the server itself rather than trust a written list. The Zoom plugin's tool reference, in the anthropics/knowledge-work-plugins repository, says there is no special Zoom utility tool for this job. Discovery goes through the MCP protocol, and checking for changes means repeating the request. The call whose live response settles the question is `tools/list`.